`query_analytics` is the tool in the multi-tenant SaaS example of Model Context Protocol (MCP) proposal SEP-2243 (created 2026-02-04, Final). Its `inputSchema` marks the tenant parameter for mirroring into an HTTP header:

```json
"tenant_id": {
  "type": "string",
  "description": "The tenant identifier",
  "x-mcp-header": "TenantId"
}
```

A Streamable HTTP call for tenant `acme-corp` then carries `Mcp-Param-TenantId: acme-corp`, which lets the platform route the request to tenant-specific infrastructure. The SEP preserves the accepted design; the current MCP specification is authoritative.